Claude Platform on AWS is an offering where Anthropic is the data processor, and its data retention policy is the same as that of the first-party Claude API. Zero data retention (ZDR) is available on request, through your Anthropic account representative. HIPAA readiness, the arrangement for protected health information, applies to those eligible features that Claude Platform on AWS supports. Amazon Bedrock is a different case, because the cloud provider is the data processor there.